**Q: If the volume for a session is already gone, can the session still be used? What would the agent find? We run self-hosted Claude Managed Agents with Docker Compose.**

A session can continue without its volume, but most of its files won't be there. The agent gets new clones of the Git repositories attached to the session and none of its other files. Notes, build output and edits that lived only in the old `/workspace` volume don't come back.

This can happen, for example, when a session sits idle with no tool call waiting for 7 days after its last turn. Have the agent upload files or run `git push` for anything worth keeping, or set `CMA_SANDBOX_WORKSPACE_KEEP` in `.env` (such as `30d`) to hold idle volumes longer.